**Q: Claude asked for two calculator calls in one Claude API response, and the second one finishes first on my server. Will it mix up the answers if I return them out of order?**

It won't, provided the IDs match. Each tool call that Claude requests gets a unique ID, and you must use those IDs when sending results back, by setting each tool result block's `tool_use_id` to the `id` of its tool use block.

Say Claude sends call `ab3` for 10 + 10 and call `po9` for 30 + 30. Your server can reply with `po9` and output 60 first, followed by `ab3` and output 20. Claude still knows which result belongs to which request, because it pairs them by ID.